**Does Anthropic connect into our network for a Claude Enterprise MCP tunnel? I'm drafting the firewall ticket and left a row for ingress.**

Delete that row. The tunnel stack, the set of components that you deploy for an MCP tunnel in Claude Enterprise, requires no inbound firewall rules. Your ticket needs two things: working DNS and outbound access. The outbound list covers the tunnel client's connections to `elm.relay.anthropic.com` and `maple.relay.anthropic.com`, the setup component's calls to `api.anthropic.com`, the path from `mcp-proxy` (the stack's proxy) to your MCP servers, and the hosts used for installs, upgrades and verification. All of these use 443 TCP except the path to your MCP servers, which follows the ports and protocols in your routes.